Anthropic's Code Modernization Playbook says that documentation for legacy systems is often lost over time through staff turnover and organizational changes. The people who originally designed and implemented the systems have often moved on as well, taking with them the contextual knowledge that made those systems comprehensible. According to the guide, critical business logic ends up trapped in code that few understand and even fewer can modify safely.